**Q: How do we steer which models teams use in Claude Code on Google Cloud? Do we have to block models outright?**

Blocking is one option, but not the only one. The Claude apps gateway, a self-hosted service between Claude Code and Claude on Google Cloud, lets administrators specify which models are available per identity provider (IdP) group, and it enforces that allowlist server-side on every request. Model defaults can be used in addition to allowlists or instead of them. In its October 27, 2026 article on Claude Code costs, Anthropic reported that setting a model default works really well: most people stick to the default, and those who switch usually do so for a reason.